To let Claude Sonnet 4.6 think between tool calls under a manual thinking budget, a Python program passes the `interleaved-thinking-2025-05-14` beta header, deprecated on that model, in a `betas` list. The reply is read by block type: `thinking` blocks expose `block.thinking`, `tool_use` blocks expose `block.name` and `block.input`, and `text` blocks expose `block.text`. The request goes through the Anthropic SDK's beta namespace, `client.beta.messages.create`, shown here with `tools` and `messages` already defined:

```python
response = client.beta.messages.create(
    model="claude-sonnet-4-6",
    max_tokens=16000,
    thinking={"type": "enabled", "budget_tokens": 10000},
    tools=tools,
    messages=messages,
    betas=["interleaved-thinking-2025-05-14"],
)
```